Dmitri maintains a payments library and has half-finished edits in his checkout. He wants a Claude Code helper to attempt a risky dependency upgrade somewhere apart from his working files. So far he has been cloning the repository by hand.

A subagent, which is a specialized assistant defined in a Markdown file, can run in its own git worktree when its frontmatter sets `isolation: worktree`:

```markdown
---
name: upgrader
description: Attempts dependency upgrades and reports what breaks
isolation: worktree
---

You upgrade dependencies, run the tests, and report failures.
```

With this setting, the subagent's Bash and PowerShell commands fail with an error if their working directory resolves to Dmitri's main checkout. Claude Code applies other checks to a subagent in a worktree too, but those checks miss some things, so he shouldn't treat the separation as complete.